**Why does every Claude Code task take me several rounds of "not quite"?**

The code works, but then I notice it pulled in a new package, or it looks nothing like our other handlers, and I go back and forth. How do I cut that down?

**Answer:** Put your definition of "done" in the first prompt. These acceptance criteria are the conditions the result has to meet, and short phrases are enough, such as "tests pass," "matches the style of the other handlers" or "no new dependencies." For your case you might write: "Add the new handler. Done means it matches the style of the other handlers, with no new dependencies." Giving Claude Code those criteria at the start is more efficient than revising over several rounds.